**The `tools` list in a Claude Messages API request**

`tools` is the request parameter that lists the tools Claude can call. A tool in it is defined by a `name`, a `description` and an `input_schema` that describes the input. The Python definition below declares a `weather` tool whose input is an object with one required string, `location`:

```python
tools = [
    {
        "name": "weather",
        "description": "Get current weather information for a location.",
        "input_schema": {
            "type": "object",
            "properties": {
                "location": {
                    "type": "string",
                    "description": "The location to get weather for.",
                }
            },
            "required": ["location"],
        },
    }
]
```